The competitor indexed performance chart in S&P Global's earnings-preview-beta report template is a multi-line chart in which every company's prices are rebased to 100. The subject company, meaning the one the earnings preview covers, is drawn as a solid thick line with `borderWidth: 3`. Competitors get thinner dashed lines with `borderWidth: 1.5` and a `borderDash` pattern. This visual hierarchy makes the subject company immediately identifiable. The `createCompPerfChart` helper applies the styles from an `isSubject` flag:

```js
borderWidth: ds.isSubject ? 3 : 1.5,
borderDash: ds.isSubject ? [] : [4, 2],
```